The SDK tool runner is the final stop of Anthropic's "Build a tool-using agent" tutorial for the Claude API. It appears in Ring 5, the last of five runnable programs, after Rings 2 through 4 have written the agentic loop by hand. The hand-coded support for several tools, for parallel calls and for tool errors all folds into this one abstraction. In the Python SDK it sits in the beta namespace as `client.beta.messages.tool_runner()`, and it takes care of error wrapping, result formatting and conversation management internally.